How does an entry in a Claude message batch declare that it carries a PDF? It states the encoding, the media type and the encoded data together in a `source` object, and it puts the prompt afterward in a separate `text` block of the same user message.

```python
content = [
    {"type": "document",
     "source": {"type": "base64", "media_type": "application/pdf", "data": pdf_data}},
    {"type": "text", "text": "What are the key findings in this document?"},
]
```

In this Python fragment for the Message Batches API, `pdf_data` is the base64-encoded PDF, and the block that wraps the `source` is the `document` block.